**Worked Example: Building a Quarterly Business Review Skill by Chatting with Claude**

Priya writes a business review every quarter and wants Claude to follow her method each time. She decides to create a custom Skill, a package of instructions and resources that teaches Claude a repeatable task. Code execution and file creation, which Skills require, is already enabled on her account.

**Describing the goal.** She starts a new chat in the Claude app and types: "I want to create a skill for writing quarterly business reviews."

**The interview.** Claude asks about her workflow: what the skill should do, what makes good output for this type of work, and when she would use it. Priya answers in ordinary language and writes no code, because Claude handles the technical structure.

**Reference materials.** She uploads her template, a style guide, and a past review she is proud of. Brand assets would also be useful at this stage.

**Saving.** Claude generates a file containing the structured skill, and Priya uses Save skill on it. The skill now appears under Customize > Skills in the left sidebar, next to Anthropic's built-in Skills. Had it been missing from that list, she could have downloaded the file, clicked Add in Customize > Skills, and chosen Upload skill.

**Using and refining it.** The next time Priya asks for a quarterly review, Claude invokes the saved skill automatically. When she wants a different section order, she asks Claude to edit the skill, and it updates the files. Editing by hand is also possible.

Her colleagues cannot see a custom Skill she uploads until she shares it with them.